Suppose you want a briefing on new developments in your field produced every Monday at 9 a.m. without asking for it. Start by producing the briefing together with Claude one time. Next, have that work saved as a skill so it can be repeated. Finally, attach a schedule to the skill, provided your plan is able to schedule work; otherwise run the skill by hand on Mondays. The scheduled result is an agent, and this route is one that Claude Academy teaches in AI Fluency for Scientists (beta).